# How to Publish a New Meta Campaign with the QuickDesign CLI

These steps use the `quickdesign meta` commands of `@quickdesign/cli` to turn saved QuickDesign designs into a new Meta ad campaign. The `--human` flag pretty-prints the output.

**1. Find the ids.** `meta accounts` gives the `ad_account_id`, which has the form `act_…`, and shows the account's currency. `meta pages` gives the `page_id`, which publishing requires. `meta pixels` is optional.

```bash
quickdesign meta accounts --human
quickdesign meta pages --human
quickdesign meta pixels --account act_X
```

**2. Choose the designs** from your library.

```bash
quickdesign design list --limit 20
```

**3. Publish.** Repeat `--design` once for each design you want to include.

```bash
quickdesign meta publish \
  --account act_X --page 1234567890 \
  --name "Summer Sale UGC" --objective OUTCOME_SALES \
  --budget 50 --pixel 987654 \
  --design 1234 --design 5678 \
  --caption "Feel the difference" --cta SHOP_NOW --url https://shop.example.com \
  --wait --human
```

Check two flags before running this. The `--budget` number is read in the major unit of the ad account's currency, so `50` means fifty units of whichever currency step 1 showed. The `--pixel` flag matters for the `OUTCOME_SALES` objective: the QuickDesign skill's Deploy Meta reference says that leaving it out still publishes but cripples optimization, and it recommends a pixel in that case.

**4. Activate in Meta Ads Manager.** The campaign, its ad set and all of its ads arrive on Meta with status=PAUSED. Until you activate the campaign in Meta Ads Manager, nothing is delivered and nothing is spent. When Claude runs the publish for a user, the QuickDesign skill has it always mention this afterwards, both as reassurance and because activation is a required manual step.